**`claude purge`**

`claude purge` is the name that Claude Code 2.1.288, released October 2, 2026, gave to the command previously called `claude project purge`. The rename did not remove the longer form. Running `claude project purge` still worked after the change, and it printed a notice when used.

```
claude purge
```